# External key configs in the Claude API: scope, attachment and lookup

The Claude API represents a CMEK (customer-managed encryption key) setup as an *external key config*. The object type is `BetaExternalKey`, and the endpoint that reads one is listed among the beta organization endpoints of the API reference.

**Scope.** A config belongs to an organization. It is not the property of one workspace. Workspaces attach to a config that lives at the organization level.

**Lookup.** Get External Key fetches one config by its ID:

```
GET /v1/organizations/external_keys/{external_key_id}
```

The only path parameter is `external_key_id`, a string of at most 2048 characters that holds the ID of the External Key. The lookup covers the caller's own organization, and the response is a single `BetaExternalKey` object, not a list. The route contains no workspace segment, which matches the organization scope of the object.

**Immutability after attachment.** The first workspace that references a config changes what can be done with it. From then on, the config's provider fields are effectively immutable. The reason is decryption: data that is already encrypted needs the config in order to be decrypted. The condition is "any workspace", so a single reference is enough to trigger it.

**Check your understanding**

1. *Who owns an external key config?* The organization owns it, and workspaces attach to it.
2. *What identifies the config in a Get External Key request?* The `external_key_id` in the URL path.
3. *Why do provider fields stop being changeable in practice?* Existing encrypted data depends on the config for decryption once a workspace references it.